The Claude SDK emits OpenTelemetry spans in Python, TypeScript, C#, Go, Java, PHP, and Ruby, seven languages in all. Spans are the units that make up a trace. This capability is part of OpenTelemetry export, a beta that Anthropic announced on October 14, 2026, in which the SDK is one of two places that spans come from; the other is the API itself.